**Can someone just tell me which `effort` levels Claude supports and whether it's all the same on Bedrock and Foundry?**

A fixed answer would go stale. Four things shift between Claude releases: whether a given model accepts `effort` at all, which levels it supports, what it does when `thinking` or `effort` is omitted, and whether a feature is available on Amazon Bedrock, Vertex AI or Microsoft Foundry. For the exact model and platform you run, get the answer from the live Models API or from Anthropic's current documentation. Assuming is unsafe, and that includes carrying over what was true for an earlier model. In a cost estimate, do the lookup before sizing anything that depends on those defaults.